The sample HTML for the Claude sign-in button (Claude Platform OAuth, beta) is a single `<a>` element with the class `claude-button`. Inside it come the Claude logo, written as inline SVG, and then the button's words. With the SVG attributes and path data shortened, the structure is:

```html
<a class="claude-button" href="/auth/claude">
  <svg ...>...</svg>
  Sign in with Claude
</a>
```